`BetaSpendLimitPeriod` is the type that expresses a spend limit's period in the Claude API's beta Spend Limits API. It is a string restricted to three values: `"daily"`, `"weekly"` and `"monthly"`. Each value is written in lowercase, and a period is exactly one of the three.

```
BetaSpendLimitPeriod = "daily" or "monthly" or "weekly"
```